A grant-writing tool on Claude Managed Agents has many moving parts: the main conversation, subagents that the main agent hands budget tables to, workflow runs that assemble attachments, an advisor, and an outcome evaluation. The developer wants slow lookups to stop blocking progress and wonders whether each part needs its own switch.

One setting on the session does it. Creating the session with `async_tools={"type": "enabled"}` turns on async tools, which let the agent continue while tool calls run. The setting covers the primary thread, the subagents, and the threads of workflow runs. Calls from those threads that are waiting reach the session stream as they come, so the client sees a subagent's funding-database lookup on that stream.

Two threads fall outside the setting: an advisor's thread and an outcome evaluation's thread. The choice is made at creation, and no session update changes it afterward.